**Q: A colleague mentioned a "Synapse" plugin for Claude, and I assumed it was something Anthropic built for neuroscience, given the name. Have I got that right?**

Not quite. Synapse is listed as a plugin in the Claude marketplace, at claude.com/marketplace/plugins/synapse, but its listing credits Sage Bionetworks rather than Anthropic. The listing describes it as the "Synapse.org MCP server by Sage Bionetworks for collaborative research data management." So the name matches Synapse.org, and the stated purpose is managing research data collaboratively, with no particular scientific field named in that description. The marketplace page for Synapse includes an "Add to Claude" link, which opens in a new tab.